By default, commands that Claude Code runs in its sandbox can't read well-known credential locations like `~/.aws` or `~/.ssh`. A `filesystem.allowRead` entry can reopen one of them, and in some Claude Desktop sessions they stay readable despite an explicit request to hide them. The hiding corresponds to the value `"standard"` of a string setting available from Claude Code v2.1.341 onward and limited to user or managed settings: `sandbox.credentials.preset`.

```json
{
  "sandbox": {
    "credentials": {
      "preset": "standard"
    }
  }
}
```